**Same health checklist for building an eval and for checking someone else's?**

Yes. For an eval of a Claude application, the checklist has two jobs, and the difference lies in how you apply it. When you're writing a new eval, treat each item as a construction requirement: the runner, the grader and the case set that you produce should satisfy it by default, without waiting for a reviewer to flag the gap. When an eval already exists, say one that a teammate hands you, the same items become a verification pass, and you run that pass before building anything on top of the eval.